A workplace tools manager at a marketing agency maintains a script that removes unneeded allow-or-block entries from Claude Tag. It has branches for 400 and 403 replies. One afternoon it stops on a 409 that it was never written to handle.

The script uses Delete Bundle Domain in the beta Claude API, `DELETE /v1/organizations/claude_tag/bundles/{bundle_id}/domains/{domain_id}`, which deletes such an entry, called a Bundle Domain. Besides its 400 and 403 codes, the method lists one error code with HTTP status 409: `slack_channel_set_up_settings_conflict`. She can confirm it by reading `error.details.error_code` in the response body and add a branch for that value. The check on the field matters because the method can also return the general Claude API HTTP errors. A successful deletion looks different: HTTP 200 with `type` set to `"bundle_domain_deleted"`.